**How do law firms that don't use Steno track down an old transcript, and what did Steno do about it first?**

According to Anthropic's case study on Steno, firms that don't use the legal support company often have their transcripts stored on attorneys' desktops or Google Drives. Finding one means emailing colleagues with a question such as "Has anyone deposed this expert witness before?" After that, someone must scour several individual transcripts for relevant information, and each might be hundreds of pages long. Steno's first answer to this problem was to offer firms centralized storage for all of their Steno transcripts. Its founders then saw a chance to go much further with generative AI.